For Claude users who want precise, real-time computation and knowledge, the Claude Marketplace includes an entry whose tagline promises those things: "Inject precise, real-time computation and knowledge". That entry, found at claude.com/marketplace/plugins/wolfram, belongs to Wolfram. The product behind it is the Wolfram MCP Server, which a user can add to Claude from the listing page.